**Q: Anthropic's full-detail prompt for Claude Opus 5.6, the one starting "Do not set yourself a word, page or item target," sounds like pure upside. Should it go in all our system prompts?**

No, it shouldn't be a default. The text asks the model never to shorten work by leaving points out, and in Anthropic's testing it did make legal work more complete. The same testing showed that responses from Claude Opus 5.6 to legal and research tasks became 25–35 percent longer and 15–25 percent more expensive. Writing that is too terse is a rare case for this model. Add the text when detailed work, such as a legal review, is missing detail you need.